A designer working on a Windows video app for language classes asks how many states the little recording indicator needs. The Zoom plugin's Windows Video SDK cloud recording guide lists five values of `RecordingStatus`, the type delivered to the delegate callback `onCloudRecordingStatus` when the recording state changes.

`RecordingStatus_Start` means recording has started, and `RecordingStatus_Stop` means it has stopped. `RecordingStatus_Pause` indicates a paused recording. `RecordingStatus_Connecting` covers the time spent connecting to the recording service. `RecordingStatus_DiskFull` means that recording stopped because storage is full.

The guide's example code handles each value in a `switch`. It sets its `m_isRecording` flag to true on `RecordingStatus_Start` and to false on both `RecordingStatus_Stop` and `RecordingStatus_DiskFull`, and it prints any other status value through a `default` branch. The designer can draw one indicator state for each of the five.